**Q: Halfway through a long Claude API session I need to give new instructions and sometimes raise the effort level. Do I just have to accept losing the prompt cache?**

Not necessarily. Both changes have a form that keeps the cached prefix usable.

For instructions, send a mid-conversation system message and leave the original system prompt unedited. For effort, use per-message effort and leave the top-level `effort` setting as it was. Per-message effort is in beta.

Editing the system prompt or changing top-level `effort` invalidates the cache, so the affected prefix is rewritten at the cache-write price.

One caveat: these two forms are not available on every Claude model. Check support for each one separately on the model you run before building on it.